**Claude's part and people's part in a single-agent-loop-kit merge**

Step 2 of Anthropic's single-agent-loop-kit, which merges two subagents into one, divides the work between Claude and the people responsible for the system.

| Moment | Claude | People |
|---|---|---|
| Before the change | Reads the "Break map" in `PLAN.md`; stops and says so if a chain or break the change touches has no task | The person decides about a gap in the break map |
| Writing the merged prompt | Lists contradictions between the two prompts in `PLAN.md` without silently choosing a side | The conflict is listed for the owners |
| Check-in | Reports, recommends and asks one question | The person decides |

An uncovered chain is treated more strictly than a break-map gap: the chain needs its task before the change. In the kit's words, "A change measured on an eval that cannot see its chains has not been measured."

The rest of the prompt work is Claude's. It reads both prompts and tool lists side by side, keeps the procedure and domain knowledge from both, and deletes what each said about the other, because a single agent now does both jobs.

The check-in follows the layout in `SKILL.md` and has three parts:

- **Found:** the comparison table, every task that changed with its cause from the trace, anything skipped, any task whose route changed, and edits to the main agent's prompt.
- **Recommend:** keep, fix or revert, or more reps when the result is unclear, with the reason, plus the next worklist item and its token estimate from the baseline (`estimate.py`, shown next to what this run used).
- **Need:** "Keep it and go on to <next item>? keep and go on / keep and stop / fix / revert".

Claude then ticks the item in `PLAN.md` with the numbers and the person's decision.